Clarifying intent before building and establishing a domain language are answers to two separate problems with AI agents. The first targets misalignment and is carried out through grilling, meaning sessions that stress-test thinking ahead of writing code. The second targets verbosity and relies on `CONTEXT.md` and ADRs to build that language. Both pairings come from the Claude marketplace listing for the plugin Matt Pocock's Skills.